**First migration for me. What should my app have ready in case Claude Opus 5.6 declines a request?**

It needs a plan for refusals and a fallback. Both are part of moving Messages API code to Claude Opus 5.6, and they apply to every starting model, from Claude Opus 4.1 through Claude Opus 5.5 and from Claude Sonnet 5 or later. Decide what your app does when a refusal comes back, and set up the fallback as part of the migration. There is one extra step if you are leaving Claude Sonnet 5.5 or Claude Sonnet 5.6: replace any Sonnet model that you currently name as a fallback or as an advisor.